The notification setup for a ski resort's lift-status assistant is finished, and the lead engineer wants seasonal developers to be able to look at the registered callback addresses without altering anything about them.

Claude Platform on AWS maps each `/v1/webhooks` route to an AWS IAM action in the `aws-external-anthropic` namespace. Four of them write, and blocking every write route means denying all four:

| Action to deny | Route |
| --- | --- |
| `CreateWebhook` | `POST /v1/webhooks` |
| `UpdateWebhook` | `POST /v1/webhooks/{id}` |
| `DeleteWebhook` | `DELETE /v1/webhooks/{id}` |
| `RotateWebhookSecret` | `POST /v1/webhooks/{id}/regenerate_signing_secret` |

For viewing, the developers get the two read actions: `ListWebhooks` for `GET /v1/webhooks` and `GetWebhook` for `GET /v1/webhooks/{id}`. The fourth row is easy to miss, because `Create*`, `Update*` and `Delete*` wildcards do not match `RotateWebhookSecret`.